A museum archivist has scanned exhibition catalogues full of photographs, price tables and artists' names. Plain text alone would leave the pictures unexplained, and she would like the tables and names captured too. She asks what extra processing is available after the catalogues are split into parts.

Unstructured Transform, a plugin in the Claude marketplace, offers optional enrichment through vision-language passes once a document has been partitioned into elements. Its listing names four: image and table descriptions, table-to-HTML conversion, named-entity recognition and generative OCR. Descriptions address her photographs and tables, table-to-HTML renders the price tables as HTML, named-entity recognition is the pass for names, and generative OCR is the text-recognition pass. Because enrichment is an optional part of a configurable pipeline, she can also leave it out.